**Avoiding wasted turns on unusable Agent Skills**

Turns can be wasted when a model sees an Agent Skill listed, tries to load it and gets blocked. An agent prevents this by never showing such a skill in the first place. Typical candidates are skills that have opted out of model-driven activation (a `disable-model-invocation` flag is one way to do so), skills a permission system denies, and skills the user has switched off in settings. Leaving them out of the skill catalog completely, instead of refusing them at activation time, is the recommended form of catalog filtering.